**The clasp on our necklace has an engraving. If I put "preserve branding" in the prompt, will Nano Banana 2 keep it?**

Don't rely on that. The QuickDesign skill in anthropics/claude-plugins-community warns that when a product or scene has visible text, Nano Banana 2 routinely drops engravings, smears printed labels into illegible text, and replaces logos with similar-but-wrong glyphs. It calls "preserve branding" hand-waving and says to name the specific text in the prompt, as in this example, where `@Image2` is the second reference image:

```
"preserve the engraved 'OTTA 925' wordmark on the silver clasp exactly as in @Image2"
```

The skill says a validator service checks for dropped fine print, and a candidate image that drops it should be retried with a sharper prompt.